**Q: What exactly is a Claude Code agent proxy credential, and will the secret show up if I read its events from the Compliance API?**

An agent proxy credential holds a secret that the Claude Code agent proxy injects into requests that Claude Code sessions send to approved external services. Every credential belongs to an agent proxy profile, which is a named, reusable bundle of access policy.

The secret never appears in the audit trail. Events in `GET /v1/compliance/activities`, such as `ccr_agent_proxy_credential_created`, carry only the credential's names and settings and never the secret material.

When you see `ccr_agent_proxy_credential_deleted`, the credential's secret material has been removed and can no longer be sent to any host.